`test-fixtures/RUNBOOK.md` holds the one instruction for trying Anthropic's On-Call Kit in 10 minutes with zero connections and zero admin work. The steps are to clone the repository anywhere, open Claude Code in it and paste that instruction. The whole setup then runs against a fictional team's 48-incident history: mining, playbook drafting, the sign-off gates and a graded validation against an answer key. Nothing real is touched. The fixture doubles as the kit's regression test: change a skill, re-run it, diff against the key.